# Worked example: a first load test of a Claude apps gateway

An operator wants to stress a Claude apps gateway with many simulated developers while calling no model provider. The `load_test_mode` block in `gateway.yaml` does this: the gateway builds and signs each provider request normally, throws it away, and streams filler text through the usual response path. The filler opens with a sentence saying it is canned.

**Step 1: version.** She upgrades every replica to Claude Code v2.1.282 or later first, since an older gateway won't start when it finds the key. Her rollback plan removes the block before any downgrade.

**Step 2: database.** She creates a separate deployment with its own empty Postgres database. With the mode on, the gateway refuses to start against a database where any developer has already spent anything.

**Step 3: configuration.** She keeps the default numbers:

```yaml
load_test_mode:
  enabled: true
  reply_tokens: 750
  reply_seconds: 9.5
```

`enabled` is mandatory once the block exists. `reply_tokens` is the approximate reply size, a whole number from 1 to 100000. `reply_seconds` is the streaming duration, from 0 to 600, with `0` delivering everything at once, as always happens for non-streaming requests.

**Step 4: simulated developers.** Her load generator adds a header to each request:

```
x-load-test-user: 1042
```

The value is a whole number of up to seven digits. Every number counts as a separate developer, carrying the email and groups of whoever's token accompanied the request.

**Step 5: confirmation.** The boot log shows a `load_test_mode is on` warning, and each `inference` audit event has `load_test: true`.

She never enables the mode on a gateway that developers use, because every request there would get the canned reply and no model would be called.